Knowing the endpoints still leaves an engineering team with decisions to make before going to production. The team picks a home for long-term copies of activity and content, settles on a way to line up output with its security information and event management (SIEM) system, and selects a method for reading the Activity Feed. Those are the three design choices behind a production integration with Anthropic's Compliance API, and none of them depends on the endpoints.